**Our setup script may run several times. If it enables the Compliance API when it's already enabled, will the call fail or reset anything?**

Neither happens. A request to the Claude API's `POST /v1/organizations/compliance_settings` that sets `state` to the value it already has succeeds, and the Compliance Settings resource is left unchanged. Your script can send `enabled` on every run without first checking the current value. The rule works in the other direction too: sending `disabled` to an organization whose Compliance API is already off succeeds and changes nothing. A repeated call can still return one of the general HTTP errors that any Claude API method can return.